**Someone on my team renamed a repo a while back, and now my Claude Tag update is being rejected because I used the old name. Will the error tell me the new one, or do I need to go hunting?**

The error tells you. In the beta Claude Tag organization API, the code `repository_renamed` (HTTP status 400) means an added entry is a former name of a repository that is available to the organization. Its details object, `BetaRepositoryRenamedErrorDetails`, carries `current_names`, a map rather than an array. Each key is such an entry as you sent it, and each key maps to the repository's current entry. Look up the old name in `current_names` to get the current one.